A request for a higher spend limit that is still pending can be granted or refused through the Claude platform's organization API. Granting it takes a `POST` to the request's path followed by `/approve`, the Approve Spend Limit Increase Request endpoint:

```
POST /v1/organizations/spend_limit_increase_requests/{spend_limit_increase_request_id}/approve
```

Refusing it takes a `POST` to the same path followed by `/deny`, the Deny Spend Limit Increase Request endpoint:

```
POST /v1/organizations/spend_limit_increase_requests/{spend_limit_increase_request_id}/deny
```